Fatima's IT team has its own launcher start Claude Code on the servers used for SSH remote sessions in Claude Desktop on third-party (3P). Their credential kind needs an AWS or Google sign-in on the host, and a server without the launcher has so far refused sessions. She plans an update and wants that safeguard checked.

The behavior changes in Claude Desktop 20.12914.0 or later. If Claude Desktop finds no launcher on a Linux or macOS host, a new session uses the user's sign-in on that host. Earlier versions refuse the session, except with an Amazon Bedrock named profile.

Before updating, Fatima checks that every host in `sshHostAllowlist`, the list of allowed hosts, names the launcher, or takes the host off. She also checks that `claudeCodeProcessWrapperEnabled` is `true` on every device, and in the bootstrap response if a bootstrap server is used. A device without that setting skips the launcher.